**Lotte Homeshopping uses both Claude and Sendbird. Which does what?**

Claude supplies the intelligence and Sendbird supplies the messaging layer. Lotte Homeshopping, a Korean home shopping operator, deployed Claude, Anthropic's AI model, through Sendbird, a messaging platform. In that arrangement Claude powers the conversational experiences, while Sendbird takes care of messaging infrastructure, security and delivery mechanisms. According to Anthropic's case study, the company settled on this combined solution after evaluating numerous solutions over several months, a process that included testing various platforms and AI providers.